Teams that reach Claude through Microsoft Foundry, Claude Platform on AWS, Amazon Bedrock, Amazon Bedrock (bedrock-runtime), or Claude Models on Google Cloud in either its Anthropic managed or Google managed form can have responses follow a JSON schema that they supply. The same is true on the Claude API itself. The feature that does this is structured outputs, and its status on all seven is stable.